Mateus maintains a tool where financial analysts ask Claude questions about sales figures. Some answers involve running code and some don't, and his dashboard crashes on the second kind when it tries to show which sandbox did the work and how long it will last.

The Claude Messages API reports this in the `container` field of the `Message` response. The field is non-null if a container tool, such as code execution, was used in the request; Mateus's code has to allow for `null`. When present, it holds the container's `id`, an `expires_at` date-time at which the container will expire, and `skills`, an array (or `null`) of skills loaded in the container.

In Python, on the parsed JSON response:

```python
container = response["container"]
if container is not None:
    print(container["id"], container["expires_at"])
    loaded = container["skills"] or []
```